**`/model` in Claude Code**

`/model [model]` switches the AI model in Claude Code and saves the choice as your default for new sessions. With no argument, it opens a picker. Pressing `s` on a row in the picker switches the model for the current session only. For models that support effort levels, the left and right arrows adjust the effort level, meaning how much reasoning the model applies. In non-interactive mode with `-p` (v2.1.205 or later), the model argument isn't saved as your default.